**Why does the Compliance API say "Not found" when I call it with my usual Claude API key?**

*My key starts with `sk-ant-api03-` and I expected a 401 at worst. Instead I get a 404.*

That prefix marks a Developer API key, which the Compliance API does not accept. The two key types it accepts are a Compliance Access Key (`sk-ant-api01-...`) and a Console Admin API key (`sk-ant-admin01-...`). When a request arrives with any other kind of key, or with no API key at all, most endpoints answer with HTTP 404, error type `not_found_error`, and this bare message:

```text
Not found
```

So a 404 that names no resource can be a credential problem. Switch to one of the two accepted key types and resend the request.